A university lecturer is planning an afternoon lab on AI agents. She needs something for the whole class to do together, something for small groups, extra work for students who finish early, and reference material for those who get stuck. She had planned to assemble all of this from separate tutorials.

The Agent SDK Workshop repository (anthropics/agent-sdk-workshop), which teaches the Claude Agent SDK for Python, has four directories that match her needs:

- `01-guided-demo/` holds one agent in four stages, improved by flipping switches in `config.py` and re-running.
- `02-breakouts/` holds use-case exercises in which students assemble an agent from pre-built tools and sub-agents.
- `extend/` holds recipes for adding your own tools, sub-agents and breakouts, intended for people who finish early.
- `docs/` holds a cheat sheet, an FAQ and troubleshooting help.